**An error that does not explain itself**

Logs from an AWS workload may show only status `401`, type `authentication_error` and the text `Authentication failed` after it tries to trade its identity token for Claude API access through Workload Identity Federation. That response is opaque, so the cause cannot be read from it. To learn why the exchange was denied, open the Claude Console and go to the authentication history page, located at `https://platform.claude.com/keys/workload-identity?tab=history`.